The tracking bot for a courier company takes a parcel number from the chat and looks it up through a tool. Malformed numbers currently come back as an ordinary result with the word "FAILED" pasted in front, and the developer wants a proper way to tell Claude that the call went wrong.

The Anthropic TypeScript SDK has one. A tool's `run` function, the code that executes when Claude calls the tool, throws a `ToolError`, and the error is reported back to the model. The class is imported from `@anthropic-ai/sdk/resources/beta/messages`. Give it a string or text blocks only: the Claude API rejects an error result that holds any other content.

```typescript
import { betaZodTool } from "@anthropic-ai/sdk/helpers/beta/zod";
import { ToolError } from "@anthropic-ai/sdk/resources/beta/messages";
import { z } from "zod";

const trackTool = betaZodTool({
  name: "track_parcel",
  inputSchema: z.object({ number: z.string() }),
  description: "Look up a parcel's delivery status",
  run: async (input) => {
    if (!isValidNumber(input.number)) {
      throw new ToolError(`Invalid parcel number: ${input.number}`);
    }
    return await lookUpParcel(input.number);
  }
});
```

`isValidNumber` and `lookUpParcel` are the company's own functions.